Confidentiality, IP indemnity and gross negligence are listed as typical liability carveouts, to be confirmed with the user alongside the standard cap and past walk-aways. Indemnification questions follow: mutual or one-way, whether IP infringement indemnity is a must-have, and what is categorically refused. Data protection questions ask whose DPA (data processing agreement) applies, whether SOC 2 is required of all vendors or only those touching customer data, and whether subprocessor approval is blocking or notification. Teams without a playbook get these in the cold-start interview of the commercial-legal plugin, in Anthropic's claude-for-legal repository.